Six months after writing a Claude Code shortcut for his freelance web work, Marcus opens it and cannot remember why it takes a second input. The one example he left himself no longer runs.

The command-development skill in the plugin-dev plugin lists five documentation principles for slash commands, and they address this kind of trouble:

1. **Write for your future self**: assume you'll forget details.
2. **Examples before explanations**: show, then tell.
3. **Progressive disclosure**: give basic information first and keep details available.
4. **Keep it current**: update the docs when the code changes.
5. **Test your docs**: verify that the examples actually work.

Marcus's lost reasoning falls under the first principle, and his broken example under the fourth and fifth. In his rewrite he leads with a working invocation, explains the second argument beneath it, places the finer points further down, and runs each example before saving the file.